**A refund tool is only needed late in some chats. Add it then, or declare it up front?**

*Claude API, long cached conversations.*

Declare it up front, but deferred. Prepending a tool to the tools array mid-conversation is the likely cause when adding a tool breaks the prompt cache. Instead, include the refund tool from the very first request with `defer_loading: true`, and let tool search load it inline.

Two limits apply. You can't defer everything: if every tool has `defer_loading: true`, the request fails with this error, and you fix it by removing `defer_loading` from at least one tool.

```
At least one tool must have defer_loading=false
```

Also, never defer the tool search tool itself.